A developer working with the Claude Tag API (beta, Claude Enterprise only) can't make Claude off by default in Slack alone. Three requests go to someone else, once the approved channels have Claude on, since the change turns Claude off in channels being used. If read-only mode is active, it has to come off first. Next, the default **Enable Claude Tag in Slack** gets switched off in claude.ai, on the Slack page of Claude Tag settings. Then read-only mode goes on, stopping people from enabling Claude manually. The person to ask for all three, one time, is an organization owner.